Noor is about to publish her first Claude plugin and has been keeping a spreadsheet of guesses about where each part will work, so that her announcement doesn't overpromise.

The submission process gives her a direct answer. When a plugin is submitted to the Claude directory, the portal shows the surfaces it supports before she submits. The surfaces are chat (claude.ai on the web, the desktop app, and the mobile apps), Cowork (tasks in the desktop app), and Claude Code, and each loads a different subset of a plugin's components.

One part of her plugin deserves attention. It includes a mod, which is code that a plugin names under `modules` in `hooks/hooks.json`. The directory lists a mod for Claude Code. Noor can check the portal's list of surfaces and write her announcement from it.